**Troubleshooting a missing built-in server in Claude Desktop on 3P**

If **Test this connection** says that a server is not included, if a bundled MCP server is absent from the **Add server** menu, or if an administrator's deployed entry for it gets dropped, the installed app is too old to contain that server. These symptoms appear in Claude Desktop on third-party (3P) deployments because built-in servers ship with specific app versions. The remedy is to upgrade Claude Desktop to a version that includes the built-in server.